Browsing her fork of the Model Context Protocol (MCP) specification repository, backend developer Yuki finds the same misspelled word in several folders, some named with dates and one named `draft`. She wonders whether to correct every copy or only the newest dated one. Neither is right, because the dated folders hold released versions. Fixes belong in the draft folders, and there are two of them:

```
docs/specification/draft/   fixes to the specification
docs/docs/draft/            fixes to the versioned guides
```

Yuki's typo is in the specification text, so she edits the file under `docs/specification/draft/` and leaves the dated folders alone. A correction to one of the versioned guides would have gone under `docs/docs/draft/`. She keeps the branch to that one concern before asking a member or maintainer to open the pull request.